# Timeline of a project under the Agent SDK Development Plugin

The Agent SDK Development Plugin lives at `plugins/agent-sdk-dev` in Anthropic's `claude-plugins-official` GitHub repository. It creates and verifies Claude Agent SDK applications in Python and TypeScript, from first scaffolding to checks against best practices and official documentation patterns. The stages below trace a TypeScript project.

1. **Creation.** The developer runs `/new-sdk-app` and answers its questions. The command checks for the newest SDK version and installs it, generates project files and configuration, adds `.env.example` and `.gitignore`, and supplies a working example suited to the use case.

2. **First verification.** A verifier agent, which inspects setup and best practices, runs automatically. TypeScript projects get `agent-sdk-verifier-ts`, while Python projects get `agent-sdk-verifier-py`.

3. **First run.** The developer stores the key and launches the agent:

```bash
echo "ANTHROPIC_API_KEY=your_key_here" > .env
npm start
```

   The plugin's best practices say that `.env` files must never be committed and API keys never hardcoded.

4. **Ongoing development.** Recommended habits are to stay on the latest SDK version, follow the SDK documentation, type check regularly with `npx tsc --noEmit`, and write test cases for what the agent does.

5. **After modifications.** Changing an existing application is one of the occasions for which the verifiers are meant. Asking "Verify my SDK application" starts a new check. Other phrasings include "Verify my TypeScript Agent SDK application", "Verify my Python Agent SDK application" and "Check if my SDK app follows best practices".

6. **Before deployment.** The verifier should run once more ahead of a production release.